**Claude's memory sounds fully automatic, which suits me since I'm terrible at keeping notes. So I can set it and forget it, right?**

Half right. Claude's memory, which carries context from one chat to the next when it is turned on, takes no effort, and it fills in as you work. The forgetting part is where to be careful. Claude chooses what goes into memory, so you need to read it from time to time to see what has been kept. To do that, open Settings and find the memory section, where you can read the contents and edit them. If you can't find that section, ask Claude where it is.